Code written against an OpenAI-style interface can't simply be redirected to Claude Platform on AWS, since the Anthropic-operated service on AWS has no compatibility endpoints for it today. A second gap affects developers comparing this platform with the first-party Claude API: one request mode is also absent. The two missing items are OpenAI-compatible API endpoints and fast mode, and both are currently unavailable on Claude Platform on AWS.